**I'm new to this. I clicked the button on the "Sign in with AWS" page in Claude Desktop, my browser opened, and the app is showing me a short code. What is it for?**

The code lets you confirm that the prompt in your browser matches the app that asked for it, so compare the two before you approve. This is the normal start of in-app AWS sign-in in Claude Desktop on 3P with Amazon Bedrock. Clicking the button on the **Sign in with AWS** page starts an OAuth device-authorization flow with your organization's IAM Identity Center OIDC endpoint and opens the AWS access portal in your system browser. Once you approve in the browser, the app closes the sign-in page.